# Troubleshooting failed service account updates in the Claude API

This entry covers failures of the beta endpoint `POST /v1/organizations/service_accounts/{service_account_id}`, which updates a service account, meaning a named non-human identity in your organization.

**The request is refused although it uses an Admin API key.**
Admin API keys are not accepted by Update Service Account. Switch to an OAuth access token that has the `org:admin` scope. You can get one by running `ant auth login --scope org:admin` or through a workload identity federation rule.

**The response is HTTP 400.**
Check whether the target account has been archived. Updates to archived service accounts are not allowed, and 400 is the status that such an attempt produces.

**Description edits succeed, but a body containing `"organization_role": "admin"` fails.**
Setting the role to `admin` may call for an interactive credential, which means a user OAuth token or a Console session. The condition applies even when the account is already an admin and the value would change nothing. If your script merely repeats the current role, remove the field from the body. If you are truly promoting the account, retry with an interactive credential.

**The response is HTTP 403.**
Read the response body and look at `error.details.error_code`. This endpoint can return the code `sandbox_egress_restricted` with status 403, and that path is where the value appears.

**The failure matches none of these.**
Like any Claude API method, Update Service Account can also return the general HTTP errors, so the cause may not be specific to service accounts.